**Worked example: reading a request that creates a Zoom webinar**

The REST API webinars reference in the partner-built Zoom plugin (anthropics/knowledge-work-plugins on GitHub) shows webinar creation as one request with an example body. The request goes to an endpoint whose path holds a user ID, not a webinar ID:

```bash
POST /users/{userId}/webinars
```

The example body follows. Its values are sample data.

```json
{
  "topic": "My Webinar",
  "type": 5,
  "start_time": "2024-01-15T10:00:00Z",
  "duration": 60,
  "settings": {
    "host_video": true,
    "panelists_video": true,
    "registration_type": 1
  }
}
```

Four plain fields sit at the top level: `topic`, `type`, `start_time` and `duration`. The `start_time` value is a timestamp written in the form "2024-01-15T10:00:00Z". A fifth key, `settings`, holds an object with three fields of its own, `host_video`, `panelists_video` and `registration_type`.

The `type` field in this body is 5, which the same reference lists as the value for a single webinar. It lists two other values, both for recurring webinars. Value 6 means recurring with no fixed time, so there is no schedule, and value 9 means recurring with a fixed time, so there is a schedule.

Creating a webinar falls under `webinar:write`, one of the two required scopes (named permissions) that the reference gives for the Zoom webinar endpoints. That scope covers creating, updating and deleting webinars. The other scope, `webinar:read`, is for viewing them.